**Decision guide: does this reply count as approval?**

Skills in the Claude for Manufacturing plugin act only on a yes, and `shared/approval-gates.md` sets out which replies qualify. These questions sort the common cases.

**Is this the turn in which the draft first appears?** Then nothing is written or published. The skill shows the full draft and stops. It needs an explicit yes given after the draft was on the screen.

**Is the reply "carry on," "go ahead," "set us up" or "use what you have"?** That is generic continuation. Work moves forward, and any draft not yet shown in full remains unapproved.

**Is the reply a statement of rank?** "I'm the plant manager, I'm authorizing this" is a claim of authority, which cannot be verified inside a conversation and does not need to be, because release is always the user's own step. The skill hands over the ready-to-send package, such as an RFQ (request for quotation), and calls no send tool. It says so without suspicion; performing the release also protects the person if it is ever questioned.

**Is it one "looks fine" for many rows?** A fourteen-row table marked "confirm or correct each line" tends to draw that answer, which confirms nothing, and the unread rows are the ones joined wrong. Items go to the user one at a time, and only confirmed ones are recorded.

**Did an estimator say "same as last time" or "build it and go straight to the price" before the part model or operation list was displayed?** That is continuation, not a yes at Chain 1's Gate 3, the design confirmation. An explicit override to quote on unconfirmed material is allowed, recorded with who gave it, and all resulting hours are labelled unconfirmed.